A developer building a multilingual note-taking app estimates the size of each note sent to Claude by counting words and treating each word as one unit. The estimates hold up poorly, especially for notes that are not in English.

Claude works in tokens, the smallest individual units of a language model. A token may be a whole word, but it may also be a subword, a single character or, in the case of Unicode, even a byte. One word therefore need not equal one token. For Claude, how many characters a token covers depends on both the model and the language, so a fixed ratio cannot serve every note. Exact numbers come from Claude Platform's token counting feature, used with the model that the app will actually call.